**Q: Am I right that budget-pacing in the Supermetrics plugin forecasts where spend will land at month end, but doesn't touch the budgets?**

Yes. The budget-pacing skill in the Supermetrics Ads & Marketing Analytics plugin, listed in the Claude marketplace, works across ad platforms and compares month-to-date spend against budget. It adds a month-end forecast for each channel, so the projection is given channel by channel. The listing marks the skill "Analysis only", meaning it reports on pacing without adjusting anything. Requests it is meant for include "budget pacing" and "are we on track with spend".